`retrieved_at`, `url`, and `content` make up a successful result from the Claude API's web fetch tool: the retrieval timestamp, the address fetched, and a document block with what was fetched. For a PDF, the document's `source` carries base64-encoded data:

```json
{
  "type": "web_fetch_result",
  "url": "https://example.com/paper.pdf",
  "content": {
    "type": "document",
    "source": {
      "type": "base64",
      "media_type": "application/pdf",
      "data": "JVBERi0xLjQKJcOkw7zDtsOfCjIgMCBvYmo..."
    },
    "citations": { "enabled": true }
  },
  "retrieved_at": "2025-08-25T10:30:02Z"
}
```

This object is the `content` of a `web_fetch_tool_result` block.